An answer key for a Claude-based knitting-pattern converter turns out to contain wrong stitch counts. The developer sighs and prepares to send every baseline prompt through the model again, expecting another long run.

That run is unnecessary. Under the `/claude-api hillclimb` workflow, which improves a Claude app by repeated rounds against a fixed eval, a wrong rubric or wrong ground truth (the expected answer) is handled by re-grading the baseline in place:

1. Correct the rubric or the expected values.
2. Re-run the judge, the grader that scores outputs, on the stored transcripts.
3. Finish this before round 1 begins.

The model does not need to be re-run. Each eval run must capture the full transcript per case, so the outputs are already saved and only the grades change. Left uncorrected, the bad stitch counts would send every round after a measurement error.